The normalization pass is Step 4 of the tabular-review skill in the corporate-legal plugin of Anthropic's claude-for-legal repository. It spot-checks quotes by re-reading the document at each cited `location` and comparing the stored `quote` character-for-character against the text there. A mismatch downgrades the cell to `needs_review`, adds the note `quote_mismatch`, and flags the whole column for a wider spot-check. The skill's reason is that if one sub-agent composed a quote, others in the same run may have too.